Claude Code, Anthropic's agentic coding tool, served as an onboarding aid on Anthropic's Infrastructure team, according to the company's article of July 24, 2025. New data scientists gave it their entire codebase so they could become productive quickly. Claude read the codebase's CLAUDE.md files and picked out the relevant ones, explained data pipeline dependencies, and showed which upstream sources fed into dashboards. Anthropic said this replaced traditional data catalog tools.